Two things puzzle the maker of an escape-room design tool. Input counts include tokens that never appear on screen, and after Claude spends a long time checking that a chain of puzzles is solvable, the next request no longer reuses the stored prompt.

Both come from how thinking interacts with prompt caching on Claude Platform. Thinking blocks, which hold Claude's reasoning, are cached along with the content around them, and they count as input tokens whenever they are read from the cache, even though the developer isn't shown them again. The lost reuse is a matter of time: a task with long thinking can run past the 5-minute cache. The 1-hour cache duration is the fit for the solvability check, because it keeps cache hits across tasks of that length.